# Design note: recording agent configuration when a session is archived

**Goal.** Our service archives sessions through the Managed Agents beta of the Claude API, and we want a log line that says which agent setup each session lists.

**Approach.** The session returned by Archive Session embeds an `agent` object, so we copy from it. Its fields are `id` (starting with `agent_`), `name`, `description`, `execution_identity`, `mcp_servers`, `model`, `multiagent`, `skills`, `system`, `tools`, `type` and `version`.

**Model.** `agent.model` is an object rather than a plain string. The model name is at `agent.model.id`, for example `claude-opus-5-5`, and its sibling fields are `effort`, `inference_geo` and `speed`.

**Skills.** Every entry in `agent.skills` has `skill_id`, `type` and `version`, and we log all three. The example response shows two types:

```json
[
  {"skill_id": "xlsx", "type": "anthropic", "version": "1"},
  {"skill_id": "skill_011CZkZFNu9hAbo3jZPRgTmx", "type": "custom", "version": "2"}
]
```

The `anthropic` skill has the short name `xlsx`, and the `custom` skill has an ID prefixed `skill_`, so the log must accept both forms. Skill versions are strings here, whereas the agent's own `version` is the number `1`.

**Tools.** In the example, `agent.tools` holds a single toolset whose type is `agent_toolset_20260401`. It has a `configs` array, empty in this case, and a `default_config` with `enabled: true` and a `permission_policy` of type `always_ask`. We log the toolset type and the policy type.